**curl reaches the gateway, yet Claude Code shows a login prompt**

A curl request to your organization's LLM gateway can succeed while Claude Code, started interactively, still asks you to log in. The successful test shows that the credential works, but the CLI may not have received it yet. Check where you stored it. Project settings are applied only once the first-run wizard and trust prompt are finished, which leaves Claude Code without a credential until then. The late-loading locations are the `env` blocks in the project's `.claude/settings.json` and `.claude/settings.local.json`.